**Q: Everything on the Azure side looks finished, including the role for Anthropic that I granted moments before. Why does Claude still reject my Key Vault key? Should I start over?**

Don't start over yet. With customer-managed encryption keys (CMEK) on Azure Key Vault, one cause of a failed verification is a role assignment that isn't in effect yet. A new role assignment can take a few minutes, so wait and then try again, for example with **Verify** in the Claude Console. If the check still fails after that wait, look at the other Azure Key Vault causes: a wrong organization tag, an unsupported key type or an AES key shorter than 256 bits, and vault network rules that block Anthropic.